**Whose credential can link an EFS customer's project and profile?**

Only a credential that belongs to an Organization Admin will do. A company serving Claude through Amazon Bedrock needs it when connecting a customer's Bedrock project with the user profile that identifies that customer to Anthropic under Enterprise Frontier Safeguards (EFS). Because no SDK method covers the operation, the developer builds the request by hand: a POST whose body carries `workspace_arn` and `application_token`, sent with the beta header `anthropic-beta: user-profiles-bedrock-workspaces-2026-10-21`. The path it goes to is `/v1/user_profiles/{profile_id}/providers/aws/bedrock_workspaces`.